A tabletop-game publisher writes rulebook examples with Claude through Claude Platform on AWS. Battle descriptions are sometimes declined, and an editor reruns them by hand on a different model. The lead developer wants to automate that step and is choosing between Claude Fable 5.2 and Claude Mythos 5.1.

Client-side fallback automates it. This SDK middleware is set once on the client and retries a refused request on the next model in the developer's list. On Claude Platform on AWS it is in beta for the Messages API and covers nine models: Claude Fable 5.2, 5.1 and 5; Claude Opus 5.6, 5.5 and 5; Claude Sonnet 5.6 and 5.5; and Claude Haiku 5.5.

No Claude Mythos model is supported on that platform, so Claude Fable 5.2 is the workable choice. In Python, the developer adds `BetaRefusalFallbackMiddleware` to the client and sends requests through the beta Messages methods.